**Quantitative and qualitative questions in the Euromonitor Passport connector for Claude**

The Euromonitor Passport connector for Claude handles two kinds of market question. Quantitative questions ask for numbers, while qualitative questions ask for explanation and context. The table sets the two side by side.

| | Quantitative questions | Qualitative questions |
|---|---|---|
| Purpose | Retrieving figures | Exploring analysis |
| What they cover | Data points, statistics, historical series, and forward-looking figures | Expert analysis, emerging trends, growth drivers, and competitive context |
| Stated scope or origin | The industries and geographies in the user's Passport subscription | Passport's narrative research |

On the numerical side, the connector reaches in both directions in time. Historical series describe the past, and forward-looking figures address what is ahead. Retrieval is limited to the industries and geographies that the user's Passport subscription includes.

On the qualitative side, the material comes from Passport's narrative research, meaning its written analysis as distinct from its statistics. A question about what is driving growth in a market, or about which trends are emerging, belongs here.

Two conditions hold for both kinds. First, the connector requires an active Euromonitor Passport subscription that covers the industries and geographies the user intends to query. Second, according to the Euromonitor Passport listing in the Claude marketplace, every response includes traceable citations to Passport sources. A user can follow a citation back to the underlying Passport source and validate each figure before putting it to use.